Not every speedup for a Claude API application leaves cost per task where it is. When a developer considers moving to a larger model, raising the effort level or running subagents concurrently, the bill goes up, and the same is true of hedged requests, keep-alives, a longer cache duration, pre-warming and fast mode. The way to judge any of them is to put today's cost per task next to the amount the change would add. Changes in this group are known as paid levers.